Having read that file handling on Claude Platform no longer needs opting in, the maintainer of a genealogy research tool prepares a pull request that strips every preview flag from file requests. One request in the diff asks only for the files belonging to a single agent run.

The cleanup is right for all but that one. The Claude Files API has left beta and needs no beta header. The exception is session-scoped file listing: a `files.list` request filtered by `scope_id`, used to see the files of one Claude Managed Agents session, requires the Managed Agents beta header `managed-agents-2026-04-01`.

So the old `files-api-2025-04-14` value can go everywhere; leaving it in still works but returns the old beta response shapes. The `scope_id` request keeps `managed-agents-2026-04-01`, supplied explicitly, since the Anthropic SDK's `client.beta.files` does not add it. On raw HTTP it is sent as `anthropic-beta: managed-agents-2026-04-01`.